The Twilio plugin for Claude Code, according to its entry on the Claude plugin marketplace, supports both messaging and voice work. On the messaging side, it names four channels for sending: SMS, WhatsApp, RCS and Twilio Email. On the voice side, it covers making calls, receiving calls, and building voice AI agents.